Over a year, a grant writer named Tobias has shaped Claude around his work: it remembers his clients, it has his skills set up, and it is linked to his Google Drive. He has been invited to try Claude's new message-style assistant and dreads rebuilding everything from zero.

No rebuilding is needed. Claude Duet runs on your Claude account, so the memory, skills, and connectors (links to apps such as Google Drive) that you've set up in Claude are there from your first message. It uses your Claude account settings too.

Tobias should also know that Claude Duet uses his plan usage limits, since it runs on the same account. It is a research preview, available by invitation on Pro, Max, and Ultra plans in the US, India, Indonesia, Brazil, and Japan.